Code Mode, an experimental feature, was added in the third-party (3P) changes of Claude Desktop v18.57950.1 (2026-12-08). It covered local Code sessions and Linux and Mac SSH hosts on Bedrock, Vertex AI or Foundry, for people who turned it on in `settings.json`. Installs configured by a device profile or a server did not get it in that version. To keep it off elsewhere, an administrator adds `REPL` to `disabledBuiltinTools`.